**I assumed I'd copy my `mcp_servers` block, credentials included, onto the agent in Claude Managed Agents. Is that how it works?**

Only the server declarations go on the agent. The Claude Agent SDK handles MCP server configuration and authentication together, in `mcp_servers` (`mcpServers` in TypeScript). Claude Managed Agents, in beta under the header `managed-agents-2026-04-01`, separates those two concerns.

The agent, which you create once with `client.beta.agents.create(...)` in Python, declares which MCP servers it uses. The credentials for those servers are supplied through a vault on the session, the resource you create with `client.beta.sessions.create(...)`. When migrating, split your existing block in two: server definitions move to the agent, and authentication moves to a vault provided on the session.